**Which Claude models can output 64K or 128K tokens**

An output ceiling of 64K tokens belongs to Claude Opus 4.5 and Claude Haiku 4.5. A ceiling of 128K belongs to Haiku 5.5; Sonnet 4.6, 5, 5.5 and 5.6; Opus 4.6, 4.7, 4.8, 5, 5.5 and 5.6; Fable 5, 5.1 and 5.2; Mythos 5, 5.1 and 5.2; and Mythos Preview. These figures are each model's maximum for the Claude API's `max_tokens` field, which must leave room for both Claude's thinking and its answer. A separate extended output beta raises the ceiling for some models in batches.